Two things write to a catering company's shared allergen-free menu notes: the agent during its planning runs, and an import script with its own API key. A dish description has changed, and each team believes the other one did it.

Claude Managed Agents (beta) can settle this through memory versions, the immutable snapshots taken for each mutation in a memory store. ListMemoryVersions filters by `session_id` to show what one session changed, or by `api_key_id` to show what one key changed:

```
GET /v1/memory_stores/{memory_store_id}/memory_versions?session_id={session_id}
GET /v1/memory_stores/{memory_store_id}/memory_versions?api_key_id={api_key_id}
```

Results are ordered newest-first. The endpoint also accepts `memory_id` to focus on the one note, `operation` to pick `created`, `modified` or `deleted` changes, and `created_at_gte` and `created_at_lte` to bound the time. These requests use `anthropic-beta: agent-memory-2026-07-22` alone, since adding `managed-agents-2026-04-01` returns a 400.